**Enrollment link call is refused for our onboarding role**

*Our onboarding service on Claude Platform on AWS calls `POST /v1/user_profiles/{id}/enrollment_url`. Its role has every profile action I could think of, pinned to one workspace ARN. What's missing?*

Possibly two things. That route has its own IAM action, `CreateUserProfileEnrollmentUrl`. Also, user profile actions are account-scoped, as `ListWorkspaces` is, so a statement naming a workspace ARN as `Resource` grants none of them. Switch to `Resource: "*"`.

The full mapping, under the `aws-external-anthropic` prefix:

| Action | Route |
| --- | --- |
| `CreateUserProfile` | `POST /v1/user_profiles` |
| `ListUserProfiles` | `GET /v1/user_profiles` |
| `GetUserProfile` | `GET /v1/user_profiles/{id}` |
| `UpdateUserProfile` | `POST /v1/user_profiles/{id}` |
| `DeleteUserProfile` | `DELETE /v1/user_profiles/{id}` |
| `CreateUserProfileEnrollmentUrl` | `POST /v1/user_profiles/{id}/enrollment_url` |